A cost-center crosswalk, such as a file named `cost-center-map.csv`, is a reference file that relates one system's cost-center codes to another's. Placed in the Claude Cowork working folder for a headcount reconciliation, it handles the cases where the HRIS (the HR roster system) and the general ledger (GL) use different codes.